A newly created environment variable credential that substitutes its secret in both headers and body is what a create call produces when it says nothing about locations. In Claude Managed Agents vaults (beta), restricting this takes a partial object: sending `{"header": true}` turns header substitution on and leaves `body` at `false`, because missing fields inside a supplied object default to `false` on create. Omitting a field and omitting the object therefore have opposite effects for `injection_location`.